# Comparing the `glob`, `grep`, `read` and `web_fetch` Tool Configs in `anthropic_beta_bedrock_agent`

The Anthropic Terraform provider, which is in public beta, includes a data source named `anthropic_beta_bedrock_agent`. It retrieves a Managed Agents agent on Amazon Bedrock by its `agent_id`. The agent's tool configurations appear in the read-only `tools` list, and the per-tool settings of the `agent_toolset_20260401` toolset sit under `tools.agent_toolset_20260401.configs`. These configs do not all have the same size.

| Attribute | Type | `glob` | `grep` | `read` | `web_fetch` |
|---|---|---|---|---|---|
| `enabled` | Boolean | yes | yes | yes | yes |
| `permission_policy` | Attributes | yes | yes | yes | yes |
| `allowed_domains` | List of String | no | no | no | yes |
| `blocked_domains` | List of String | no | no | no | yes |
| `max_content_tokens` | Number | no | no | no | yes |
| `url_sources` | Attributes | no | no | no | yes |

The `glob`, `grep` and `read` configs are identical in shape. Each has exactly two attributes, `enabled` and `permission_policy`, and the second is described as the permission policy for tool execution. The `web_fetch` config carries those same two and adds four more, for a total of six. Every attribute in the table is read-only.

One level down, the `permission_policy` of `glob`, `grep` and `read` holds three read-only nested attributes named `always_allow`, `always_ask` and `auto`. The `edit` tool's policy has the same three. In the generated schema, none of these three attributes has any fields listed inside it, so a path such as `tools.agent_toolset_20260401.configs.grep.permission_policy.auto` is as deep as that branch goes.